Legacy ZDR is the short name for legacy zero data retention. In an organization that has it, an iOS or macOS app using App Attest to call the Claude API gets a 400 error for requests to Covered Models, such as Claude Opus 5.6 and Claude Fable 5.2, which require 30-day retention. The error occurs even if Developer API keys can call those models with Legacy ZDR. Enabling 30-day retention for the app's workspace allows the requests, and the setting covers that workspace's Developer API key requests too.